**Q: Has Anthropic ranked Plus AI MCP as the best presentation plugin? I saw "highest-rated" on its page.**

That phrase is not presented as an Anthropic ranking. It is the tagline on the Plus AI MCP listing in the Claude marketplace, which reads "Highest-rated MCP for professional presentation makers." Treat it as the listing's own claim about the product. The listing gives no rating figure or comparison alongside it. The rest of the listing describes the plugin's functions: Plus AI MCP lets you create and edit PowerPoint presentations with Plus AI directly from Claude, including building decks from documents and notes and applying your own templates.